**Screen-reader output in Claude Code 2.1.200**

Claude Code 2.1.200 improved what screen readers receive in three ways. Decorative glyphs are now hidden. Symbols in the transcript are read as short labels. Nested tables are read as lines in this form:

```
Header: value.
```

The three changes shipped together as a single accessibility improvement listed in the Claude Code changelog for that version.